The spreadsheet that tracks costs for a vintage-car parts finder multiplies tokens by price and stops there. The finder's agent, running on Claude Managed Agents, also searches the web many times per job and can run for a long while, so the developer's homemade cutoff misses part of the spend.

A session budget replaces that arithmetic. It is a dollar cap on one session's list cost, and the platform meters three things toward that cost: tokens, web searches, and session running time. Enforcement happens on the platform, so no counter is needed in the application, and the budget works with any model that has a list price.

The amount is set in cents ("500" is $5). The session pauses with `stop_reason: budget_reached` at the cap or a fraction beyond it.